A translator at a publishing house mentions that he asked Anthropic to take a second look at a usage policy warning he received in Claude. His administrator wants to find that request in the organization's records. The Claude Compliance API logs it in the activity feed as `org_warning_appeal_submitted`, which records that a member sent Anthropic a request to review a usage policy warning. The administrator filters for it like this:

```
GET /v1/compliance/activities?activity_types[]=org_warning_appeal_submitted
```

Every such activity includes `warning_appeal_id`, the tagged ID of the request, which looks like "wapl_01HX...". The entry also carries an `actor`, plus the optional `created_at` field.